**Does someone need to approve a held version?**

Normally nobody does. In Claude Enterprise with content scanning on, a plugin version that was stored and held for its scan is usually served by itself once the scan finishes acceptably. Release is not assured, though, because a failed scan or an upload that cancels the wait can keep it from ever reaching members. Repeatedly checking the Plugins API for `latest_version_id` and `served_version_id` to agree is therefore the wrong approach. The acceptable result is a `content_scan` showing `completed` with either `pass` or `warn`.